October 2026 and June 2026 divide five Claude models into two groups. Claude Opus 5.6 and Claude Sonnet 5.6 have their most extensive and reliable knowledge through October 2026. For Claude Haiku 5.5, Claude Fable 5.2 and Claude Mythos 5.2, that point comes in June 2026. The date is known as the reliable knowledge cutoff. On Mythos 5.2 the training data cutoff, listed separately, falls in June 2026 as well.